**Making packaged instructions available to a Messages API request**

A freight company's backend calls Claude through the Messages API to produce shipment summaries. The developer has already uploaded a package of summary rules and helper scripts, but her requests make no reference to it, and she wants to know how to connect the two.

Her package is an Agent Skill, a bundle of instructions, metadata and optional resources. Using one in the Messages API takes two things in the request:

1. List the Skill in `container.skills`, giving its `type` and `skill_id`. Each Skill gets its own entry with those two fields.
2. Include the code execution tool.

The second step is needed because Skills run in the code execution tool's container. With both parts in place, Claude uses the Skill automatically when it is relevant to the request. Managed Agents attach Skills in a different way, through the agent's `skills` array or a mounted GitHub repository.